A user who wants to scaffold, develop or build a brand-new plugin, starting from nothing, can be walked through the process within a cowork session. The Claude marketplace's Plugin Management plugin supplies that guidance through a dedicated skill, and the skill's name is `create-cowork-plugin`.